`messages->create()` followed by a loop over `$message->content` forms a complete question-and-answer exchange with the Claude API in the Anthropic PHP SDK. The call takes `model`, `maxTokens` and `messages` as named arguments, and the loop prints only blocks whose type is `text`.

```php
$message = $client->messages->create(
    model: 'claude-opus-5-6',
    maxTokens: 16000,
    messages: [
        ['role' => 'user', 'content' => 'What is the capital of France?'],
    ],
);

foreach ($message->content as $block) {
    if ($block->type === 'text') {
        echo $block->text;
    }
}
```

Adding `break;` after the `echo` stops the output at the first text block.